A developer extending a factory's quality tools wants to know which piece of software may create, change or close an entry in the list of open quality problems. In the claude-for-manufacturing plugin, kept in Anthropic's claude-plugins-official GitHub repository, a handoff contract called the quality register record answers this. It is at contract version 1 and defines the shape of one register row.

Two skills produce that row. `ncr-writeup`, which writes the nonconformance report (NCR), creates the row, updates it, and closes it on the user's word. `root-cause-capa`, which drafts the 8D investigation, adds the investigation fields. Both skills write the required integer field `contract_version`:

```yaml
contract_version: 1
record_key: Fairview_NCR-2026-0141
```

A change to how rows are created or closed therefore concerns `ncr-writeup`, and a change to how the investigation appears concerns `root-cause-capa`.